`enabledPlugins` and `extraKnownMarketplaces` are the only two keys that a Claude Code cloud session with several repositories reads from each repository's `.claude/settings.json` in an Anthropic-hosted environment. Such a session starts above the clones, and it ignores permission rules, hooks, `env`, and every other key in those files. Even though `extraKnownMarketplaces` is read, the marketplaces a repository declares there still aren't added in a cloud session. This rule is specific to Anthropic-hosted environments.